Scenario planning, part of the Robin (Workplace) integration for Claude, is for workplace teams with Robin's planning permissions. It drafts seat assignments on a building's floor plan without touching the live plan. Users can review exactly what the draft would change, including any bookings it would cancel. They can invite collaborators to review the draft and then publish it when they are ready.